# Discernment in the AI Fluency Framework

Claude Academy's AI Fluency Framework Foundations course teaches Discernment as one of the AI Fluency competencies. Discernment is your ability to thoughtfully evaluate three things: what an AI produces, how it produces it, and how it behaves.

## Three types

Each of those three objects of evaluation has its own type of Discernment:

- **Product Discernment** evaluates the quality of AI outputs.
- **Process Discernment** assesses how the AI approached the task.
- **Performance Discernment** evaluates how the AI behaved during the interaction itself.

The first examines the result, the second the route taken to the result, and the third the conduct of the AI while you were working with it.

## Its relationship to Description

The framework presents Discernment as the flip side of another competency, Description. Description helps you communicate your intentions clearly to an AI. Discernment helps you evaluate whether what you receive meets your needs. One concerns what you send, and the other concerns what comes back.

The two are not separate stages that each happen once. They work hand-in-hand in a continuous feedback loop, in which you describe what you want, judge the response, and carry that judgment into what you describe next.

## Why the competency matters

According to the framework, even the most advanced AI systems benefit from human judgment and oversight. Product, Process and Performance Discernment, used together, help ensure that your collaboration with AI remains guided by thoughtful human judgment.